**`max_tokens` at `xhigh` or `max` effort with task budgets**

`max_tokens` is the hard cap on tokens generated per request in the Claude Messages API. When a task budget (the beta advisory allowance for a whole agentic loop, header `task-budgets-2026-03-13`, supported models only) is used with the effort parameter at `xhigh` or `max`, set `max_tokens` to at least 64k. Effort governs how deeply Claude reasons about each step, and this size gives Claude room to think and act on each request.